**Identifier prefixes compared: `anthropic_beta_claude_tag_slack_workspaces`**

Two families of identifiers appear in the `anthropic_beta_claude_tag_slack_workspaces` data source of the Anthropic Terraform provider (public beta). One family belongs to Slack. The other consists of the `slws_` and `slch_` identifiers of workspace and channel objects. All of them are strings, and the prefix tells them apart.

| Attribute | What it identifies | Starts with |
|---|---|---|
| `items.slack.workspace_id` | The workspace, by Slack's own identifier | `T`, such as `T0123ABCD` |
| `items.sources.enabled.slack_workspace.slack_workspace_id` | The workspace | `slws_` |
| `items.sources.enabled.slack_channel.slack_channel_id` | The channel | `slch_` |
| `items.sources.environment_id.slack_channel.slack_channel_id` | The channel | `slch_` |
| `items.sources.enabled.slack_parent_channel.slack_channel_id` | The parent channel | `slch_` |
| `items.sources.enabled.slack_grid_channel.slack.channel_id` | The channel, by Slack's own identifier | `C` or `G`, such as `C0456EFGH` |
| `items.sources.enabled.slack_grid_channel.slack.workspace_id` | The workspace that channel is in, by Slack's own identifier | `T`, such as `T0123ABCD` |

The `sources` attribute reports which settings level a value comes from, and its levels do not all use the same family. The `slack_workspace`, `slack_channel` and `slack_parent_channel` levels hold an `slws_` or `slch_` identifier directly. The `slack_grid_channel` level instead nests a `slack` attribute that holds Slack's own identifiers for the channel under another workspace.

One name needs care. As an optional argument of the data source, `slack_workspace_id` takes Slack's identifier, the value found in `slack.workspace_id`. Inside `items.sources.enabled.slack_workspace`, an attribute with the same name holds the `slws_` identifier. The channel and the parent channel also share an attribute name, `slack_channel_id`, and only the enclosing level shows which of the two is meant.